**Where prompt caching, citations and extended thinking are taught**

Prompt caching gets three lessons on Claude Academy: an introduction, one on its rules, and one showing it in action. Before those come lessons on extended thinking, image support, PDF support and citations, and after them comes a lesson on code execution together with the Files API. A developer who needs any of these capabilities can study them in the "Features of Claude" module of "Building with the Claude API."